An integration that rejects values it has never seen can break against the beta Claude Tag API for Claude Enterprise organizations, since new ones may appear at any time. Keep unfamiliar values as plain strings, and fall back on the HTTP status for an error whose code you don't recognize. The fields that can grow are an error's `error.details.error_code` and the `type` of a domain entry's action, a credential's authentication, a Bundle target, a setting's source, a reply mode, or a guest policy.